**If something isn't counted toward input tokens, it can't take up context window space either, right?**

With async tools on the Claude Messages API, it can. You declare the wait tool in `tools` so that Claude can call it when it has nothing else to do or say until a result arrives. With that tool declared, the API might add a short paragraph to the system prompt. The paragraph doesn't count toward input tokens, yet it uses some of the context window. The text that the API adds to running results and late results is treated differently: that text does count toward input tokens. In both cases the API supplies the text, and your application doesn't write or parse any of it.